**Apart from the prefix check, when can Claude Fable 5.2's thinking blocks go missing from a conversation I send to the API?**

There are two situations to plan for.

One is a model change. A router switch, a client-side retry or a classifier refusal fallback (re-running a declined request on another model) can move the conversation to a model that can't read Claude Fable 5.2's blocks. The API drops those blocks, the request succeeds, and the dropped input tokens aren't billed.

The other is an account change. The API drops Claude Fable 5.2 thinking blocks that another account produced. When you replay a stored conversation, send it through the account that produced it or through an account linked to that one.